**My existing results use `case_id`. Do I have to rename every field to fit the Claude eval hill-climbing `results.jsonl` format?**

`case_id` can stay: the report's adapter accepts `prompt_id`, `id` or `case_id`. Performance keys are stricter and are read by exact name, so latency must be `latency_s`. A row for one case and one rep (repeated run) looks like this:

```json
{ "prompt_id": "case_17", "rep": 0, "prompt": "...full prompt text...",
  "tags": ["topic-a", "hard"],
  "grade": {"pass": 1, "quality": 7.2, "verbosity": 3.0},
  "explanation": {"quality": "Cites two sources; balanced."},
  "model": "claude-opus-5-6",
  "latency_s": 12.4,
  "tool_calls": 2, "web_searches": 1,
  "usage": {"input_tokens": 1200, "output_tokens": 480} }
```

Write the whole prompt into `prompt`, since the report displays it. Order matters in `tags`, because `tags[0]` is the primary grouping key.